**Scopes for a Claude Enterprise project tagging job?**

Up to three, all on an Enterprise Admin API key:

- `read:project_tags` permits `GET` requests to the project tag endpoints.
- `write:project_tags` permits `POST` requests to those endpoints.
- `read:analytics` is needed if the job will obtain project IDs from the Analytics API.

A job that reads tag keys, writes tags on claude.ai projects and finds project IDs through the Analytics API needs all three. Tell your primary owner the full list before the key is created, since scopes can't be added to an Admin API key later. Project tags are in beta.